An organization's identity provider and network controls, not a managed settings file, have to handle the Claude Code GitHub Action, personal accounts on unmanaged computers, and browsers or other apps. Sessions of these kinds never read the settings stored on a managed computer. The HIPAA settings example README for Claude Code lists them among the gaps left by its example files, `settings-hipaa.json` and `managed-mcp-hipaa.json`.